A bookkeeper runs a scheduled Cowork task in Claude Desktop that clears old drafts from a folder each week. She approved the deletions once, and she asks her administrator how long that permission holds and whether it can be shortened.

The managed key is `mcpScheduledTaskApprovalLifetimeDays`. Claude Desktop v5.1231.0 (2026-11-10) made it also set how many days a scheduled Cowork task's approval to delete files in one of its folders lasts.

- With the key unset, the delete approval lasts 30 days, while the task's other approvals still have no limit.
- With a number such as `7`, the delete approval lasts that many days.
- With `0`, that approval is turned off.

Her office leaves the key unset, so her approval runs out after 30 days. To shorten it to a week, the administrator sets the key to `7`.